**Why a clicked slash command does not run at once in Claude Code**

If a slash command appears in the Claude Code prompt after a click but nothing executes, that is intended: Enter is the step that runs it. Clicks used to launch the command immediately. Release 2.1.162, dated June 3, 2026, changed the autocomplete menu so that a click only inserts the command into the prompt.